# Problem set: the price of a large tool catalog on the Claude API

A tool definition is the schema that describes a tool to Claude. Each one attached to a request is billed as input on every turn, and several MCP servers together can contribute hundreds. The problems use Anthropic's experiment on an earlier Claude model: a triage agent with two tools of its own, plus real definitions from public MCP servers, up to 502 tools in total.

**Problem 1. How did cost behave with everything loaded?**
It followed the schema tokens in each request, going from $0.55 per run to $1.02 at 502 tools.

**Problem 2. What did deferral save at 502 tools?**
With the extras marked `defer_loading` behind tool search, so that a definition loads only when needed, the run held at $0.56 regardless of catalog size. The difference is $1.02 − $0.56 = $0.46 per run.

**Problem 3. Did the full catalog confuse the model?**
No. That model never called a wrong tool, and accuracy fell in the same range under both setups. At this scale, the benefit of deferral is financial.

**Problem 4. Should every tool be deferred?**
Leave the 3 to 5 most used tools loaded. Claude can then call them directly, with no search step.

**Problem 5. A developer sets the following on the MCP connector and sends no tool search tool. Predict the result.**

```text
default_config: {defer_loading: true}
```

The setting defers the server's toolset. On the same earlier model, deferring a public GitHub MCP server this way lowered run cost at equal accuracy. When the request lacked a tool search tool, however, not one run called the server's tools. The developer needs to add the tool search tool.